**Finding what each person spends on Claude Code**

Two routes lead to user-level Claude Code spend. For activity figures and estimated cost per user, a Claude Console organization has the Claude Code Analytics API. The other route is the beta Usage and Cost Analytics API, which serves both Claude Console and Claude Enterprise organizations. Call its cost endpoint with the product filter set to `claude_code` and the grouping set to `actor`:

```
GET /v1/organizations/analytics/cost?starting_at=2026-09-01T00:00:00Z&ending_at=2026-10-01T00:00:00Z&products[]=claude_code&group_by[]=actor
```